Fax.Plus, a fax plugin in the Claude marketplace, lists six tools for working with faxes: `list-faxes`, `get-fax`, `get-fax-report`, `get-fax-thumbnail`, `delete-fax` and `bulk-update-faxes`. Two file tools appear alongside them, `get-file` and `get-file-page`. The tools are shown by name in the Tools part of the Fax.Plus listing, which also includes tools for the outbox, contacts, members and numbers.